**Users say our support bot's replies read like telegrams since we moved to Claude Opus 5.6. Should I add a "write clearly" rule on top of our style guide?**

Look at what you can delete first. When Claude Opus 5.6's writing is hard to follow, the recommended fix is to take outdated style rules out of the system prompt. A rule that tells the model to drop grammar for the sake of brevity is a typical example. In Anthropic's testing, Claude Opus 5.6 wrote more naturally once such rules were gone, and the text became easier to read.

Roll out the trimmed system prompt in new conversations only. Editing it in the middle of a conversation can fail the prefix check and return a 400 error.